**The Cloud gateway screen in Claude Code**

The **Cloud gateway** screen starts a Claude for Government sign-in in Claude Code (early access), once the administrator's managed settings are on the device. It shows the gateway address and appears after running `claude` in a terminal, or `/login` at the Claude Code prompt for someone who has used Claude Code on that device before. The user presses **Enter**. After the certificate check, Claude Code opens the sign-in page in the default browser and displays a one-time code in the terminal. The user signs in with the agency's identity provider, confirms the page's code matches the terminal, and approves.